**Q: Construction sites are full of cameras and sensors now, so surely most of that data gets put to use already?**

A: Very little of it does, according to Anthropic's case study on Presien, a company that builds safety-focused computer vision for heavy machinery. The case study says construction and mining sites generate massive amounts of data, but less than 5% of it is ever acted on. Operators produce enormous volumes of video and sensor data for incident prevention and site management. To show the stakes, the case study cites a U.S. Bureau of Labor Statistics estimate that a worker dies from a preventable injury in the U.S. every 104 minutes.